Tomás is building an internal tool for a retail chain, and his first draft puts the Claude options for a Slack workspace directly at the top level of the JSON body, as in `{"enabled": true}`.

The beta Update Slack Workspace endpoint of the Claude API expects them one level down. Its request body takes a parameter named `settings`, of type `BetaClaudeTagSettingsUpdate`, and that object holds the Claude Tag settings to change. The corrected body for `POST /v1/organizations/claude_tag/slack_workspaces/{id}` looks like this:

```json
{
  "settings": {
    "enabled": true,
    "instructions": "Keep replies short."
  }
}
```

Only the settings being changed need to appear inside `settings`. One that is omitted stays unchanged, and one sent as null is cleared so that the workspace inherits it.